**`autoMemoryEnabled` and `claudeMd` in Claude Desktop Code sessions**

`autoMemoryEnabled` and `claudeMd` are settings in the JSON on the Enterprise Admin Console's **Claude Code** page, which uses the same format as `managed-settings.json`. In Claude Desktop 20.24353.0 or later, both reach Code sessions on the computer. With `autoMemoryEnabled` set to `false`, Claude Code's own memory is off in those sessions. The text in `claudeMd` is followed by Claude as instructions. Values that an admin saved before users had that version take effect as well.

```json
{
  "autoMemoryEnabled": false
}
```